**More detail and less repetition in two Claude Code notices**

Once per server, rather than on every launch, is how often Claude Code announces MCP servers awaiting authentication as of version 2.1.268; this applies to the startup notice worded "N MCP servers need authentication". That version also lets users see the number of lines removed and the point at which the removal begins when their memory file is truncated, details now included in the MEMORY.md truncation warning.